**Q: I picked an output style in Claude Code and figured it applied everywhere. Why do my subagents' reports ignore it?**

An output style shapes the main conversation's responses, and it never reaches a non-fork subagent. Each subagent runs its own system prompt, made of the agent's own prompt plus environment details that Claude Code appends, so your output style doesn't shape what it writes.

A fork, the kind of subagent that doesn't start from a fresh context, is the exception: your output style does shape its responses. For a custom subagent, you can write style instructions into its own prompt, which lives in the markdown body or the `prompt` field.